CLI sign-in, Workload Identity Federation, App Attest and Developer API keys share one purpose on Claude Platform: they let code call Claude, for example to send a message. All four apply to accounts and organizations in the Claude Console at `platform.claude.com`. Managing the organization itself is handled separately. Tasks such as inviting members or reading usage fall under Admin API keys and tokens.